**Q: My follow-up requests on a message thread are tiny, often one sentence. Are they too short to ever reach the prompt caching minimum?**

The size of the individual request isn't what gets measured. On a Claude Messages API message thread (beta, header `message-threads-2026-08-12`), a continue request carries only the new messages, but the minimum cacheable length is checked against the full conversation together with `system` and `tools`. A one-sentence follow-up can therefore be cached once that total is long enough.

The same rule explains empty caches early on: until the conversation plus `system` and `tools` reaches the minimum, nothing is cached at all. To cache each turn, you still need to send a top-level `cache_control` on every request of the thread.